# Using an incognito chat in Claude Desktop on 3P: a guide for users

If your administrator has set `incognitoChatsEnabled` to `true` in Claude Desktop on third-party platforms (3P), version 20.10192.0 or later, you can hold a conversation that stays out of your history and search. Look for the ghost icon at the top right of the home screen. It is called **Use incognito**, and it starts the chat.

**What Claude does with files.** You can attach files, and Claude can read them. It can't create or change files or artifacts, and it can't run code.

**Which plugins are present.** Plugins from your organization load, and so do plugins from your organization's marketplaces. Their hooks receive your prompts and the tool results just as they do in any chat. A plugin that you uploaded yourself doesn't load, and neither does one you installed from a marketplace that doesn't belong to your organization.

**How long the chat lasts.** Claude Desktop deletes the chat from your device in these cases:

- The app quits or restarts.
- You sign out.
- You start the app again after a crash.
- The app stays open and nobody uses the chat for 30 days. If your administrator set `chatSessionRetentionDays`, that number of days applies instead.

A deleted incognito chat can't be recovered, so copy out any text you want to keep before you quit the app or sign out.